Seeing `✘ Failed to connect` right after adding the Playwright Model Context Protocol (MCP) server to Claude Code isn't necessarily a fault: `npx` may still be downloading the package. A retry shortly afterward shows `✔ Connected` once the download completes, and only a failure that survives a couple of retries calls for troubleshooting. The check matters because the `Added` message from `claude mcp add` confirms a saved entry, not a working command. The command that displays these statuses is `claude mcp list`.